To fetch copies of flagged messages, a developer at a weather-briefing service builds storage paths by hand from the workspace's `wrkspc_` ID. Every lookup misses.

In Enterprise Frontier Safeguards (beta) on Claude Platform, the Safety Case file (Anthropic's request to investigate messages) already gives the paths. Each entry in its `transcripts` array has:

* `item_id`, the `id` of the Messages API response.
* `user_profile_id`, the user profile that sent the message. Anthropic can omit this key even if you sent a profile.
* `object_key`, the location in your bucket of the Transcript, a readable copy of the message.

The folder inside `object_key` is the workspace's UUID, not its `wrkspc_` ID, or `default` when the messages name no workspace. The developer should use the key as given and handle two gaps: `object_key` is `null` if Anthropic kept no copy, and the object it points to can be absent.